**Q: Averaging per-item scores into one headline number is fine for most evals, right?**

For typical-case quality, yes. The audit checklist in Anthropic's eval-audit-and-sweep skill (`references/audit.md`, in the cwc-workshops repository) calls averaging the right default when that is the question being asked. It makes an exception for rare or high-stakes behaviours, such as safety violations, data deletion or irreversible actions. For those, a mean gets diluted by the many easy cases, so the checklist says a fail-on-any-occurrence aggregate (any single instance fails the result) or a worst-case aggregate often reflects what actually matters better. The check it asks Claude to run is whether the way per-item scores roll up matches the question the eval is meant to answer.